An intern building her first company forecast has ten lines of profit and loss and a single row for total sales. She asks her mentor how much detail a professional version should carry.

Her mentor points to Task 2 (Financial Modeling) of the initiating-coverage skill, part of the equity-research plugin in Anthropic's anthropics/financial-services repository, which gives Claude numeric size targets for the Excel model. The Income Statement should have 40-50 line items. The Revenue Model tab carries two breakdowns: 20-30 rows for the product breakdown and 15-20 rows for the geography breakdown.

These counts appear among the skill's completeness standards and again in its success criteria, which call for "detailed revenue breakdowns (20-30 rows by product, 15-20 rows by geography)". Measured against them, her ten-line statement and one revenue row are well short, so she would expand sales by product and by geography and add income statement lines.